**Similar names to keep apart in TypeScript, C# and PHP federation code**

Handing the result of AWS STS `GetWebIdentityToken` to an Anthropic SDK for Claude API Workload Identity Federation requires an option whose name depends on the language, and some names differ only slightly. A repeat STS call on every refresh happens where the option accepts a token provider. TypeScript writes `identityTokenProvider` with a lowercase first letter, C# capitalizes it as `IdentityTokenProvider`, and PHP drops a word to give `identityProvider`. Go uses `option.WithFederationTokenProvider()`, Java uses `IdentityTokenConfig`, and Rust uses `.identity_token()`.